Labeled examples show which intent a given message belongs to, but they cover only those messages. When two support categories differ in subtle ways, a developer wants Claude to carry the dividing line over to tickets it has not been shown. For a router built on a model like `claude-haiku-5-5`, the way to do this is to keep the examples and also explain in the prompt what distinguishes each intent. That explanation of intent distinctions is the extra step for especially nuanced intents in Claude ticket routing.